**Decision guide: does Popups Design & Copy - Automations.app match your popup project?**

Four questions compare a project against what the Claude marketplace listing for the Popups Design & Copy - Automations.app plugin claims.

**Is your popup type among those named?** The listing says the plugin designs five types: spin-the-wheel, exit-intent, discount, newsletter and lead capture popups. An exit-intent popup is one triggered as a visitor seems about to leave, and a lead capture popup gathers contact details from prospective customers.

**Is your kind of business covered?** Four groups are named outright: SaaS (software as a service), ecommerce, agencies and creators. A business outside those groups is still included by the listing's own wording, which ends its list with "any industry."

**Do you want planning help as well as design and copy?** Beyond those two outputs, the plugin is described as planning three further things. One is targeting, which decides who is shown a popup. Another is accessibility checks, which examine whether people with disabilities can use it. The third is A/B tests, in which two variants are compared. The listing's verb for all three is "plan."

**Where will the result go?** Poptin is not required. A team with its own popup builder can use the plugin's result there, and preparing that result for Poptin is offered as an optional alternative.